It is late, and an on-call engineer at a travel startup has only a terminal, an API key and an ID pasted from an alert. She wants to see the record of the agent run behind that alert without writing any application code.

One curl command against the Claude API does it. Get Session, a beta Managed Agents endpoint, returns the session whose ID appears at the end of the URL. She sets `SESSION_ID` to the ID from the alert, puts her key in `ANTHROPIC_API_KEY` and runs:

```bash
curl https://api.anthropic.com/v1/sessions/$SESSION_ID \
    -H 'anthropic-version: 2026-10-21' \
    -H 'anthropic-beta: managed-agents-2026-04-01' \
    -H "Authorization: Bearer $ANTHROPIC_API_KEY"
```

The key travels as a bearer token in the `Authorization` header. A 200 response carries the session as JSON, including its `status`, `agent` and `usage`. Claude Platform on AWS and Google Cloud (Anthropic managed) use different URLs and credentials.